**Agent Platform User role**

Agent Platform User (`roles/aiplatform.user`) is an Identity and Access Management (IAM) role that includes the `aiplatform.endpoints.predict` permission. That permission is what the calling identity needs in order to call Claude Models on Google Cloud (Google managed). Agent Platform User is one role that qualifies; the requirement is a role containing the permission. Each person needs this access on their own account, even when the project is already prepared.